`/workspace`, when used as the working directory of a self-hosted Claude Managed Agents (beta) worker, must exist before the worker starts. On a new host, create it and give write access to the user that the worker runs as. macOS is the exception to the path itself: its root volume is read-only, so `mkdir` can't create `/workspace`. Create `~/workspace` there instead, and give the SDK its full path, since `~` isn't expanded.